# "You should know" notes in Claude Code

During a long task, Claude can make a choice without mentioning it or produce a result that deserves a second look. "You should know" is a Claude Code feature that searches for one such thing you may have missed, such as an unstated tradeoff or a result that may be off. What it finds appears as a brief note above the prompt input:

```text
  Heads up · There was a change to how folder sharing starts in June, which may have bumped usage metrics artificially.
  1: Learn more   2: Knew this already   0: Dismiss
```

## Turning it on

The feature is a built-in mod, meaning a plugin that ships inside Claude Code. It's off by default and needs Claude Code v2.1.287 or later. At the Claude Code prompt, run:

```text
/plugin enable cc-plugin-you-should-know@builtin
```

When `/plugin` doesn't list the mod, this command reports either that the plugin isn't installed in this project or that your organization's policy blocks it.

## Where the notes come from

A side agent periodically rereads the conversation while Claude works through a longer task. It's a separate request to the same model the session uses. Since it has no tools, reading files, running commands and altering Claude's work are all beyond it.

## Responding

With the prompt input empty, type just the digit next to your choice. In the note above, `2` closes it and records the topic as known, `0` simply closes it, and `1` opens a short explanation.